**Q: I'm new to this and all I have is a spreadsheet export. I guess I have to rename my columns to exact headers before cash-flow-snapshot will take it?**

No renaming is required, because the column naming is flexible. A CSV upload for the cash-flow-snapshot skill in Anthropic's Small Business plugin is parsed as income and expense tabular data, and it needs four columns: date, amount, type (income or expense) and description. Those four have to be present, but the headers can be worded differently. If the columns are ambiguous, the skill tells Claude to show the header row and ask you to confirm the mapping.